**I pushed a bad version of my custom Claude skill. Is deleting the whole skill and starting over the only way to remove it?**

It isn't. The Claude Platform Skills API has two separate delete operations, one for a single version and one for the skill itself:

```
DELETE /v1/skills/{id}/versions/{version}
DELETE /v1/skills/{id}
```

Use the first, Delete Version, with the skill's ID and the version you want gone. The second, Delete Skill, targets the skill. Before deleting, `GET /v1/skills/{id}/versions` lists the skill's versions, and `GET /v1/skills/{id}/versions/{version}` retrieves the one you suspect.